Claude Science (beta), Anthropic's set of scientific research tools for Claude, has been offered as a standalone desktop app, and access is now shifting from that app into Claude itself. The place to use it inside Claude is claude.ai/science. It is rolling out on Pro, Max, Ultra, Team, and Enterprise plans, and Team and Enterprise organizations need an Owner or Primary Owner to turn it on.